**Getting the In-Client OAuth code in a Zoom app**

Token exchange for a Zoom app's In-Client OAuth flow happens on the app's backend, which needs a code sent to it by the app. The Zoom Apps SDK hands over that `code`, along with a `state` value, once authorization is complete. Both values are read from the event object in a handler for `onAuthorized`.

```javascript
zoomSdk.addEventListener('onAuthorized', (event) => {
  const { code, state } = event;
  // Send code to backend for token exchange
});
```